**Someone deleted a Claude Tag credential outside the API, and the Activity Feed's rule event doesn't name it. Can I trace it back?**

Often, by following `rule_id`:

1. Find the `ccr_agent_proxy_rule_created` event with the same `rule_id`. This step works only if the feed recorded one.
2. Read its `injected_credential_id`, the Bundle credential's `id`. If the field is unset, the rule is a domain entry.
3. Look for a later `ccr_agent_proxy_credential_rotated` event (a secret replaced outside the API) with that ID in `previous_credential_id`. If there is one, the credential's new `id` is in that event's `credential_id`.

The same steps fit any rule event that doesn't carry a credential ID itself. The Claude Tag API is in beta, for Claude Enterprise organizations only.